# Choosing a CA replacement procedure for a Claude Enterprise MCP tunnel

An MCP tunnel in Claude Enterprise depends on a certificate authority (CA). Once that CA expires, requests fail, and the tunnel stack does not renew it. Four questions determine how to replace it.

**1. Is this a research preview tunnel?** Open the tunnel's page in claude.ai. A **Beta** badge, a **Beta token**, or a missing **Connect tokens** section marks a research preview tunnel. In that case, read the guidance on upgrading from research preview before anything else.

**2. What did you supply when you deployed?** The Helm values or the Docker Compose `setup` service show the answer.

| Supplied | Helm values | Compose `setup` service | Replace |
| --- | --- | --- | --- |
| No certificate | Neither `caSecret` nor `serverCertSecret` | `--register-ca` | The CA that setup created |
| A CA and its key | `caSecret` | `--ca-dir` | Your own CA |
| A server certificate | `serverCertSecret` | None | The CA of your server certificate |

Installs made with `kubectl apply` or Kustomize always belong in the last row and use the Helm steps. For those installs and for Argo CD, the Helm instructions apply wherever the tool has none of its own.

**3. What is the deadline?** Complete the replacement before the CA's expiry date. If you supplied a CA and its key, finish more than 90 days ahead of that date.

**4. Has the CA already been revoked?** The row you chose still applies, with three adjustments. Deploy a new connect token first if the old one leaked. Leave out the step that revokes the old CA. If the procedure uses a setup token, an Owner still revokes it, and on Helm you still delete the `tunnel-setup` Secret.